Who retries a Claude request that failed because Anthropic couldn't reach a customer-managed encryption key (CMEK) depends on the API. On the Messages API, you receive a 503 error with the code `cmek_key_unreachable` and can retry it yourself. Automatic retries come with the Message Batches API, which stops trying once the key is available again or the batch has expired.